Why are a few Claude API tasks so much slower than the others? The answer decides the fix. If they stall, look at retry settings, rate-limit headroom and doing compaction away from the user's path. If the work is simply long, use limits and signals, knowing that a stop forfeits the answer whenever it fires. If the cause is variance, use hedged requests, which add the cost of a second attempt on every task that hits the deadline.